**Having weekly and monthly reports run on their own**

A channel readout that is due every week, or a campaign report that is due every month, is work Claude can run at a regular interval for a marketing team. The output still needs a human check: compare its figures with the underlying reports ahead of any presentation. Claude calls these recurring runs scheduled tasks. A new one may act without asking for approval, so look at its approval mode once it exists.